**Q: My regression suite has to record precisely which Claude Haiku 4.5 build it ran against. How do I lock the version on the Claude API?**

Send the dated model ID, `claude-haiku-4-5-20251001`. That string names a pinned snapshot, meaning one fixed version of Claude Haiku 4.5, so it is the value to write into your test logs.

The Claude API also accepts the shorter `claude-haiku-4-5`. It is an alias provided for convenience, and it resolves to the snapshot `claude-haiku-4-5-20251001`, so earlier runs that used the short name were not calling a separate model. The dated form applies as written on the Claude API; several cloud platforms spell the Claude Haiku 4.5 ID differently.